**Can a Claude Code subagent with `permissionMode: acceptEdits` get out of plan mode if my main conversation is in it?**

Not as an ordinary subagent. While the main conversation is in `plan` mode, the subagent is held in plan mode regardless of the `permissionMode` value in its frontmatter. The exception is a subagent running as an agent team teammate, which follows the agent teams rules instead.

One value does change the behavior a little. With `permissionMode: dontAsk`, the subagent remains in plan mode but stops prompting you. Any action that plan mode would normally put in front of you for approval is denied outright.